A tutoring app on Claude Opus 5.6 corrected a typo in a saved student session, and that session now fails with a 400 from the Claude API: `Invalid signature in thinking block`. The edited history was replayed with thinking blocks, which hold the model's earlier reasoning. Claude Opus 5.6 rejects that on every account.

To rescue the session once, the developer strips the thinking block named in the error and every thinking block after it. If the history holds `role: "system"` messages, or two same-role messages in a row, every thinking block must go. Text and tool calls stay.

The alternative is setting `prefix_mismatch_behavior: "drop_block"`. That option works only with thinking on, so it can't be combined with the `between_tools` thinking type on Claude Sonnet 5.5. After recovering, the app should keep transcripts append-only.